# The send-to-user tool

A long-running, asynchronous agent sometimes has something the user must read word for word before the work is finished. For Claude Fable 5 agents, the pattern for this is a client-side tool, one that your application defines and handles, whose single input is the message to show. Calling it puts the message in front of the user while the agent's turn continues.

Three kinds of content suit it: a deliverable such as a generated code snippet or a drafted message, a progress update containing specific numbers, and a direct reply to something the user asked in the middle of the loop.

```json
{
  "name": "send_to_user",
  "description": "Display a message directly to the user. Use this for progress updates, partial results, or content the user must see exactly as written before the task finishes.",
  "input_schema": {
    "type": "object",
    "properties": {
      "message": {
        "type": "string",
        "description": "The content to display to the user."
      }
    },
    "required": ["message"]
  }
}
```

The application has two jobs when Claude calls the tool. It renders the input directly in the interface, and it sends back a simple acknowledgement as the tool result. The content arrives intact because tool inputs are never summarized.

A definition alone produces little, since Claude Fable 5 rarely calls `send_to_user` unless the system prompt tells it to. The tool is therefore paired with elicitation language, meaning an instruction that prompts the call:

```text
Between tool calls, when you have content the user must read verbatim (a partial deliverable, a direct answer to their question), call the send_to_user tool with that content. Use send_to_user only for user-facing content, not for narration or reasoning.
```